One .NET worker produces two newsletters for a regional theatre group, and the box office wants the ticket-sales newsletter sent to Claude under one particular key, kept in a variable named `MY_API_KEY`.

When a specific key has to be injected, the Anthropic C# SDK offers the `ApiKey` property on `AnthropicClient`:

```csharp
using Anthropic;

AnthropicClient client = new() {
    ApiKey = Environment.GetEnvironmentVariable("MY_API_KEY") ?? throw new Exception("MY_API_KEY is not set")
};
```

The value is read at run time and is never written into the code. The `throw` matters because of a side effect: assigning `ApiKey` at all, even to null, stops the client from reading an `ant auth login` profile. A missing variable would therefore not fall back to that profile. Where no particular key is required, plain `new()` resolves credentials from the environment.